**Q: Does every cloud platform client in the Rust crate support Managed Agents?**

We call Claude through a cloud provider. I assumed all the platform clients in the Anthropic Rust SDK have the same surface, so I could create agents from whichever one we use. True?

**A:** No, the platform clients differ here. Among the cloud platform clients in the Anthropic Rust SDK, just two carry the Managed Agents methods: `platforms::aws` and `platforms::google_cloud`. Those methods are the beta ones found under `client.beta()`, such as `client.beta().agents()` and `client.beta().environments()`. Any other cloud platform client in the crate lacks them. Check which module your client comes from before you plan a Managed Agents integration around it.